To learn what a file, project document or artifact is called after seeing it in the Claude Compliance API Activity Feed, make a second request, since the activity carries no name. Two conditions apply: the item must not have been deleted, and the activity must include its ID, in the form `claude_artifact_version_*`, `claude_proj_doc_*` or `claude_file_*`. Send that ID to the corresponding Compliance API metadata endpoint. The credential is a Compliance Access Key holding `read:compliance_user_data`.